**`serverCertSecret` and certificate renewal on Helm**

`serverCertSecret` names the Secret, `tunnel-tls`, that you update when renewing your own server certificate on a Helm install of a Claude Enterprise MCP tunnel. Run this from the directory holding the new `tls.crt` and `tls.key`:

```bash
kubectl -n mcp-tunnel create secret generic tunnel-tls \
  --from-file=tls.crt --from-file=tls.key --dry-run=client -o yaml |
  kubectl -n mcp-tunnel patch secret tunnel-tls --patch-file /dev/stdin
```

An install with another install name uses that name in place of `mcp-tunnel`.